**Our Claude compliance log has an update labeled `cmek_external_key_id`. What changed, and what are the two values next to it?**

The customer-managed encryption key configured for a region was changed. That label is one of the `type` values inside the `updates` array of `platform_google_managed_project_data_controls_updated`, the Claude Compliance API activity that `GET /v1/compliance/activities` returns when a Google Cloud project's Google-managed data controls are updated. The two values are External Key IDs: `previous_value` identifies the old key and `current_value` identifies the new one. Read `region` on the same item to see which region is affected. Either value is absent if the region had no key on that side of the change.